**Q: Normally `client.messages.create()` hands me a finished message, which is lovely, but today I need to go one level lower and touch the HTTP response. What does the Anthropic Python SDK give me for that?**

There are two properties to choose from, depending on what you're after. Calling a method through `.with_raw_response` gives you the raw HTTP response, which suits reading headers or other metadata. Calling it through `.with_streaming_response` lets you stream the response body yourself, and it has to be used as a context manager. Both slot in before the method name, as in `client.messages.with_raw_response.create(...)` and `client.messages.with_streaming_response.create(...)`.

Watch out for the word "streaming" in the second name. It refers to the HTTP body. Receiving Claude's output as events is a separate feature of the Python SDK, so `.with_streaming_response` isn't the tool for that job.